Claude Tag Bundles, the named sets of access that Claude can use in a Slack channel or workspace, can be managed in two places. Creating a Bundle and editing it are possible both in claude.ai and through the Claude Tag API, where the Create Bundle endpoint is in beta. Two actions are the exception: changing a Bundle's connectors and deleting the Bundle can be done only in claude.ai.